# Troubleshooting: Claude Tag Says a Host Is Blocked

**Symptom.** In a Slack channel, Claude Tag reports that it cannot reach a host, or a command in its sandbox (the isolated environment built for the thread) fails to connect. Outbound requests pass through Agent Proxy, the network boundary around the sandbox. GitHub API requests and git operations are not checked against the layers below.

**Cause 1: no layer allows the host.** Agent Proxy tests each destination against three allow layers: a credential's allowed websites, allowed domain entries, and the environment's network access setting. One match is enough, provided no blocked domain stops the request. With zero matches, the request is refused, and Claude names the host in the thread so an admin can add it.

**Cause 2: a blocked domain applies.** A blocked domain covering the channel stops the request. The exception is a domain entry or connector at a narrower scope that allows it.

**Cause 3: a method or path limit.** Restricting a domain to certain methods or paths removes the environment's network access for that domain. With only `GET` allowed on `example.com`, a `POST` fails even in an environment that allows everything. Limits placed on a `*` entry do not have this effect.

**Cause 4: assuming scripts are exempt.** A `curl` command or a `fetch` call in code that Claude runs is held to the same rules and fails unless a layer allows its host.

**Cause 5: the protocol.** Agent Proxy carries only HTTP and HTTPS. SSH or a database's native wire protocol will not get through, and allowing the host does not change that.